**Comparison: Sales Practice Before AI Simulation and with Yoodli**

Yoodli is a learning platform that uses Claude to run AI sales roleplays, in which a rep talks with a persona, a simulated character. Anthropic's Yoodli case study contrasts this approach with earlier enterprise training.

| Aspect | Before AI practice simulations | With Yoodli |
|---|---|---|
| Format | Teams relied on classroom sessions, recorded examples and occasional manager-led practice. | The system loads a scenario, persona and evaluation framework that the organization defined. |
| Practice partner | A manager ran the roleplay, which took significant time. | An AI persona replies in real time, for example as a skeptical buyer, a frustrated customer or a direct report in a difficult performance conversation. |
| Feedback | Quality varied depending on who was coaching. | Feedback is consistent and structured, and the system tracks signals like pacing, filler words and conversational structure. |
| Timing | Call analytics reviewed conversations only after they happened. | Reps rehearse aloud before the call, with speech converted to text during the session. |

The older approach also left enablement leaders with little visibility into who had practiced, how well they did, or whether new messaging was spreading across teams. "Too often, reps learned how to handle critical conversations through real experience on live customer calls rather than structured, repeatable practice," said Yoodli CTO Derek Sessions.

The case study attaches numbers to the change. Snowflake, a Yoodli customer, got back more than 1,600 manager hours each quarter that had gone into manual, repetitive roleplay sessions, and 94% of its more than 3,000 sales reps participated. Across customer organizations, new sales hires ramp 40% faster, and reps who complete three or more practice scenarios a week close 23% more deals.